OTPS is the abbreviation for output speed in tokens per second, one of four latency measures for the Claude API. Its window opens at the first token of a response and closes at the last, so the wait before the response starts is excluded and belongs to time to first token. Thinking tokens are part of the count, which means the figure describes the delivery rate of the whole response and not only its visible text.